The token-doctor skill, part of the AI Adoption plugin in the Claude marketplace, delivers its diagnosis of Claude Code and Cowork spend as a doctor-style report written to the terminal. It also has an optional step: it can fan out Haiku subagents in parallel over the user's top sessions, and that pass produces habit-level recommendations.